An agent refactoring a library catalog's search service discovers it also needs the shared data-models project, which lives in a different GitHub repo. The developer looks for a call that adds the second repo to the session already in progress.

In Claude Managed Agents, GitHub repositories mounted as `github_repository` resources stay attached for the whole life of the session. Changing which repositories are mounted means creating a new session, with one `resources` entry for each repo needed:

```ts
const session = await client.beta.sessions.create({
  agent: agent.id,
  environment_id: envId,
  resources: [
    { type: 'github_repository', url: 'https://github.com/owner/search',
      authorization_token: process.env.GITHUB_TOKEN },
    { type: 'github_repository', url: 'https://github.com/owner/models',
      authorization_token: process.env.GITHUB_TOKEN },
  ],
});
```

This TypeScript example mounts both from the start. A running session does allow one related change: a repo's `authorization_token` can be rotated through `client.beta.sessions.resources.update`.